A hobbyist hosts a recipe-suggestion chat bot on a small rented server. She has read that production code can call Claude with short-lived tokens, but her hosting company gives programs nothing that proves what they are. No signed token is available for her code to present.

For her server, the right credential for the Claude API is a Developer API key. The short-lived option, Workload Identity Federation (WIF), depends on an identity provider: a service such as GitHub Actions, AWS, Google Cloud, or Kubernetes that issues a workload a signed token describing it. A host that supplies no such token leaves WIF without its prerequisite.

A Developer API key is a secret that she creates and sends with each request, and it works with the Messages API that her bot needs. Setting the `ANTHROPIC_API_KEY` environment variable on the server makes the Claude SDK use that key.